**Q: Mythos Preview, thinking on, user sends a follow-up in plain text. Cache miss on the history?**

No. Mythos Preview preserves thinking blocks from previous turns by default on the Claude API, so a regular user message (anything other than a tool result) sent with thinking enabled leaves the messages cache, the cached conversation history, valid. Claude Fable 5, Claude Fable 5.1 and Claude Fable 5.2 behave the same way, as do Claude Mythos 5, Claude Mythos 5.1 and Claude Mythos 5.2. This assumes thinking stays on from one request to the next. Turning it on or off between requests is a different invalidator, and it breaks the messages cache on every model, these seven included.